# Worked example: setting up a second Claude Console organization

Priya created her company's Claude Console organization with her work email. The company now wants a second one, so she signs up again with that address and lands back in the organization she already has. This is expected, because one email address can create only one Console organization. A new one requires a work email that isn't yet registered with Anthropic.

Her colleague Marcus will own the new organization and has an unregistered work address. He does the signup himself, since whoever signs up becomes Primary Owner.

1. He chooses "Continue with email." "Continue with Google" is also offered, and "Continue with SSO" appears when the domain uses single sign-on.
2. He verifies his address through the link sent to his inbox.
3. He fills in the organization details form with the organization name, entity type, country, and intended use, then chooses "Complete setup."

The organization is created with a default Workspace, and Marcus is taken to its Console. As Primary Owner he adds a payment method at platform.claude.com/settings/billing. At platform.claude.com/settings/members he invites people and assigns roles such as Admin, Billing, and Developer.

He invites Priya at her existing address. She can accept and switch between both organizations on that same email.

Later, a developer needs access to a project Workspace, one of the spaces that separate API resources by use case. The developer must join the organization first. Then, on the Members page, "Add to workspace" takes the Workspace, the member, and the Workspace role.